Participants in Anthropic's Agent SDK workshop aren't limited to the breakouts that come with the anthropics/agent-sdk-workshop repository. Anyone with a use case of their own can add a sixth breakout, meaning another agent folder under `02-breakouts/` with its own tool choices, prompt and JSON data. A short route of about five minutes exists, and the full procedure is written out in the recipe `extend/add-a-breakout.md`.